**We removed a member from our Claude Team organization by mistake. If I add him back with the same email, he gets everything back, right?**

Only part of it comes back. When a member is removed from a Claude Team or Enterprise organization and later added back to the same organization using the same email address, his previous chats will be restored.

His previous projects will not be restored, and neither will the chats associated with those projects. That includes private projects he created himself. Your Primary Owner can export his project data and chats, although custom data retention settings may affect this.